A user of the TRES Finance plugin for Claude Code who pastes a long hex string beginning with 0x, which is a transaction hash, and asks any question about it should set off a particular skill. So should a request that pairs a hash with words such as "explain", "analyze", "diagram", "visualize", "tell the story of" or "show me what happened in". Claude is directed to use this skill every time it analyzes a transaction hash rather than relying on memory alone. The skill in question is `tres-tx-story`.